**Q: My understanding is that one browser action in the Claude Messages API handles text boxes, dropdowns and checkboxes alike. Have I got that right?**

You have. The browser toolset's `form_input` action sets the value of a form element, and it covers input, textarea, select and checkbox elements. What changes is the kind of value supplied. A checkbox takes a boolean. A select, meaning a dropdown, takes either an option's value or its text.

This input sets a checkbox, identified by an element reference from a prior `read_page` or `find` result:

```json
{
  "target": { "type": "ref", "ref": "ref_7" },
  "value": true
}
```

For a select element, `value` would hold the option value or the option text instead of a boolean.